**The `release_notes` parameter of Create Plugin**

`release_notes` is an optional string in the form data of Create Plugin (`POST /v1/organizations/plugins`), the Claude Plugins API endpoint that Claude Enterprise organizations use to upload a new Plugin. It holds up to 5,000 characters. The text is stored with the version that the request creates, and it appears in the version history in claude.ai.